**Q: I assumed Claude would write a clinical trial protocol mostly from public trials and FDA material. Why would I need to upload our own files?**

The proportions run the other way. Most of a clinical trial protocol comes from your company's own documents and the prior clinical data on the drug, so Claude drafts from the files you attach. Similar trials and FDA guidance serve as references, for instance when Claude checks your planned primary endpoint against them.

That makes your attachments the core input. Include internal documents on the drug, prior clinical data and all preclinical data, including toxicology, and leave out personal health information. The finished draft still needs clinical, regulatory and legal review, since it is not medical, legal or regulatory advice.